What needs removing from the transcript determines the context editing strategy on the Claude API (beta `context-management-2025-06-27`). For thinking blocks, pick `clear_thinking_20251015`:

```json
{"context_management": {"edits": [{"type": "clear_thinking_20251015"}]}}
```

For outdated tool results, pick `clear_tool_uses_20250919`. When the parameters Claude passed in its `tool_use` blocks should go as well, add the optional setting `clear_tool_inputs: true` to that tool strategy.